**Refreshing a firewall list after a Claude Desktop update**

A network engineer at a manufacturing plant built her firewall rules from a host list she exported from Claude Desktop months ago. She wants to know whether it is still complete.

If her third-party deployment has moved to v3.6556.1 (2026-10-22), she should export the firewall allowlist from the Setup window again. That release added `hcaptcha.com` and `*.hcaptcha.com`, for sign-ins on Anthropic's pages: Claude Console, the admin console and Claude.ai import. The list also gained the hosts of MCP servers and plugin marketplaces that a bootstrap server or the admin console delivers.

Update checks changed in the same release. They use `releases.claude.com` when `bootstrapUrl` is on `config.claude.com` and `bootstrapEnabled` is not off, and this holds even with `updateViaUpdatesHost` off.